**The traffic changed, so does the setting still fit?**

An application's requests may drift toward a different kind of work, its prompt may be substantially rewritten, or it may move to another model. In each case the earlier Claude API measurement describes conditions that no longer apply. Teams that saved their sample requests and the check that judged outcomes can replay them at each effort level and get current numbers. What they are redrawing is the effort curve, which is specific to both workload and model.